An administrator of a third-party (3P) Claude Desktop deployment who wanted to block one model, or an entire family like `opus`, while leaving the rest usable got a setting for it on 2026-12-29 in v20.10192.0. The block held inside Claude Desktop even when the model list named those models, but it did not extend to Claude Code run in a terminal or to the Microsoft 365 add-in. The setting was called `deniedModels`.